Not every line of a due-diligence memo or spreadsheet carries the same risk. If a label in the model is slightly off, little is lost, so a quick look is enough. If a statement about a delayed revenue date or an added study is wrong, the valuation is wrong with it, so that statement must be followed back to the original filing. Scaling the checking to the consequences of an error is the recommended way to verify financial analysis produced by Claude.